Mei-Ling is adding a feature to an insurance agency's dashboard that shows the machine-written recap of an agent's phone conversation. Her code builds every per-person URL from one shared prefix, `/phone/users/`, and she is about to use it here too.

That prefix does not match this endpoint. In the Zoom Phone API, as listed in the Phone reference of the partner-built Zoom plugin in Anthropic's knowledge-work-plugins repository, a user's AI call summary detail comes from a path with the singular word `user`:

```
GET /phone/user/{userId}/ai_call_summary/{aiCallSummaryId}
```

Its operation ID is `getUserAICallSummary`, and it needs both a `userId` and an `aiCallSummaryId`. The other per-user endpoints in the same Call Logs group use the plural form, for example `/phone/users/{userId}/call_logs`. Mei-Ling therefore writes this path separately with `/phone/user/`, under the base URL `https://api.zoom.us/v2`.